**Same paragraph, same token count, whichever Sonnet model I use. Correct?** I sized our output limits carefully on Claude Sonnet 4.6 and planned to reuse them.

**Answer:** Not correct for this upgrade. Claude Sonnet 5 has a new tokenizer, the component that splits text into tokens, and it produces approximately 30 percent more tokens for the same text. By that figure, an answer of 1,000 tokens on Claude Sonnet 4.6 would come to roughly 1,300. The exact increase depends on your content and workload shape, so treat 30 percent as an estimate. The practical effect is that `max_tokens` limits tuned for Claude Sonnet 4.6 might truncate equivalent output on Claude Sonnet 5, and they deserve a second look before you reuse them.